Running `get-trusted-access-program` from the AWS CLI reports where an AWS account stands in the Amazon Bedrock program for offering zero data retention (ZDR) to end customers (your company's own customers).

```bash
aws bedrock get-trusted-access-program \
  --program-identifier anthropic-zdr-platform \
  --region us-east-1
```

The status has to be `eligible` before you opt the account in. Anthropic approves the account first, which can take a few minutes after the terms are accepted. If more than an hour goes by without approval, raise it with your Anthropic account team.